**The Customize page in Claude**

Customize is the sidebar entry in claude.ai and the Claude desktop app where you add MCP connectors, skills, and plugins. Its address is https://claude.ai/customize. All three kinds of customization are added from this one place. The sidebar may show Plugins instead of Customize, and in that case Plugins is where you go to add them.